An 81% reading in one place and a 90% reading in another can both describe the same Claude Code session. The 90% came from Claude Code's "context used" notice, which counts toward the auto-compact point. The 81% was computed against the whole context window, a larger denominator, since the auto-compact point sits lower. That pair of numbers was seen while testing Token Weather, the mod from anthropics/claude-code-playground that forecasts context use in a band above the prompt, and its README lists the gap as a limitation.